A subagent's `model` frontmatter field can set the model for one background session in Claude Code's agent view (research preview). Dispatch the subagent by starting the prompt with its name or by mentioning `@name`. Two things block the field. While a `/model` choice in the dispatch input applies, it isn't used, so enter `/model default` there. It is also ignored if you launched with `claude agents --model`; in that case run `claude agents` in your shell without `--model`.